Learners can check their understanding after every topic when studying Claude on Vertex AI through Claude Academy, because each of the eight modules finishes with its own quiz. A final assessment quiz comes after those, which brings the count to nine, and a completion badge is on offer as well. This arrangement belongs to the course "Claude with Google Cloud's Vertex AI."